Tomasz is building an advisory agent for a small hotel group with the Python Claude Agent SDK. He has drafted two descriptions of tone, one for owners and one for the IT contractor, pasted them into a single text file next to his script, and wonders where they actually belong.

Those descriptions should become output styles, which let one agent write differently for different audiences. The Claude Agent SDK expects one markdown file per style, kept in the `.claude/output-styles/` folder of the agent's working directory, the directory set by `cwd`. The Claude Cookbook's chief of staff agent uses `cwd="chief_of_staff_agent"`, so its executive style lives here:

```
chief_of_staff_agent/.claude/output-styles/executive.md
```

Tomasz splits his text into two files in the matching folder of his own project. He must also pass `setting_sources=["project"]` in `ClaudeAgentOptions` so that the SDK loads them.